Claude's browser use tool, which lets Claude work with webpages in a browser your application runs, has stable status on these platforms:

- Claude API
- Amazon Bedrock
- Amazon Bedrock (bedrock-runtime)
- Claude Platform on AWS
- Claude Models on Google Cloud (Anthropic managed)
- Claude Models on Google Cloud (Google managed)
- Microsoft Foundry

One exception applies: the tool isn't currently available in Claude Managed Agents.